**Q: About to add the STS ingress rule for Claude Tag. Pre-flight checks?**

Two of them. Start with the workload identity provider you created for Claude's Google Cloud identity connection, and confirm it has its attribute condition, the setting that decides which of Claude's tokens get accepted. Next, go through all the other providers in that Google Cloud project and confirm that each one accepts only tokens you trust. Both checks belong before the change, because Google requires the VPC Service Controls ingress rule for `sts.googleapis.com` to allow any identity. Once it's in place, anyone can send a token to any workload identity pool in the project, and each pool's provider decides what gets through.